Several credentials can be present at once when the `ant` CLI calls the Claude API, such as an API key in the environment and a stored OAuth profile. To see which source and profile were chosen, read the output of `ant auth status`. That output is purely a status report, and the command's exit code shouldn't be wired into scripts as a test of healthy credentials.